A research analyst tells Jonas, her administrator, that code Claude runs in a chat cannot install a library it needs. Jonas can check the rule in force through the Claude Compliance API with `GET /v1/compliance/organizations/{organization_id}/settings`.

The string setting `code_execution_domain_allowlist_template` ("Domain allowlist") shows which domains code execution can reach in chats and Cowork:

- `custom` permits the domains that admins added to `code_execution_domain_allowlist` ("Additional allowed domains").
- `package_managers` permits those same domains and also package managers.
- `full_egress` permits all domains.

A value of `custom` would fit her symptom if the needed domain was never added. Jonas should also look for null. While network access is off, the template is null and `code_execution_domain_allowlist` is an empty list.